Claude Sonnet 5.6, Claude Sonnet 5.5 and Claude Sonnet 5 are billed identically on the Message Batches API, the asynchronous way to submit many Claude API Messages requests together. Each costs $1 / MTok for input and $5 / MTok for output, with MTok meaning million tokens. Claude Sonnet 4.6 has a higher batch price, at $1.50 / MTok for input and $7.50 / MTok for output.